Quotes for make-to-order jobs, nonconformance write-ups, 8D problem-solving reports, breakdown diagnosis and the morning production numbers are everyday plant tasks that one Anthropic plugin covers with skills. Underneath those skills sits a single dataset assembled out of the plant's existing systems and exports. The plugin is called Claude for Manufacturing, and it lives in Anthropic's `claude-plugins-official` repository on GitHub.